**Three forms of the `agent` field on a thread**

An escape-room design studio archives a record of every agent that contributed to a puzzle set. Its export assumes each record has the same columns, and some rows come out half empty.

In Claude Managed Agents (beta), a `SessionThread` describes the thread in which one agent runs, and its `agent` field comes in three shapes:

- **Resolved snapshot** of the agent's config: `id`, `name`, `model`, `system`, `tools`, `skills`, `mcp_servers` and `version`.
- **Advisor form**, on the thread of an advisor that the agent consults mid-turn. It has just two fields: `{"type": "advisor", "model": ...}`.
- **`inline` form**, for agents that a workflow or the coordinator defines. It is the session agent's config without `id`, `version` or `multiagent`, and with its own `name`, `description` and `system`.

The export should therefore expect `id` and `version` on snapshots only, and expect no `name` on advisor rows.